Anthropic's Enterprise AI Transformation Guide for Retail recommends conducting a post-mortem once each pilot concludes, to examine what unfolded and why. The review covers quantitative results and qualitative insights such as unexpected benefits, friction points and workarounds that teams invented. On the technical side, it probes system reliability, integration challenges, data quality surprises and infrastructure needs that appeared only under real-world conditions. It also asks why some teams embraced the technology while others quietly resisted. The guide says to document these learnings systematically, since they become the foundation for scaling successful pilots.